The greenhouse-monitoring team keeps production and experiments in separate Claude workspaces. Anders signed in once with `ant auth login` and hoped to reach both from his terminal. One sign-in can't cover them, because a token from an interactive `ant` CLI sign-in is scoped to one workspace at most.

He needs a named profile for the second workspace. A profile is where the CLI stores a sign-in, and signing in under a new name creates it:

```bash
ant auth login --profile other-ws
```

The command is interactive, and he picks the experiments workspace in the browser. If he knows the ID, he can skip the workspace picker:

```bash
ant auth login --profile other-ws --workspace-id wrkspc_01...
```

Either sign-in makes `other-ws` the active profile, so `ant profile activate default` takes him back to his usual one.